A game studio keeps its programmers on Opus 4.6 in Claude Code through an environment variable. Tomasz, the engine lead, notices that his sessions hold 200K tokens of context, while a friend whose company uses Opus 4.8 gets 1M without configuring anything.

The difference comes from Claude Code's default windows for pinned model IDs, meaning IDs set in variables such as `ANTHROPIC_DEFAULT_OPUS_MODEL`. An ID matched to a model with a native 1M window, such as Opus 4.8 or Sonnet 5, gets 1M by default. An ID matched to another model gets 200K.

For Opus 4.6 or Sonnet 4.6, appending the `[1m]` suffix to the ID raises the window to 1M, so the studio can keep its version:

```bash
export ANTHROPIC_DEFAULT_OPUS_MODEL='claude-opus-4-6[1m]'
```

The suffix belongs only on models that support 1M context.